On the first screen of guided setup for Claude for Government, Tom notices that his water authority's name has two letters swapped. He clicks around looking for a field to fix it and finds nothing editable. He considers finishing setup and correcting the spelling in the admin portal afterward.

That plan won't work. The screen is the Welcome step of the tenant setup wizard, and it only summarizes what Anthropic has already configured for the deployment; it is read-only. The tenant name can't be edited anywhere in the portal, so no later page will let Tom repair it himself.

The right move is to stop and contact Anthropic about the misspelling before continuing with the remaining steps. The same applies to any other detail on the Welcome step that looks incorrect.